**What's on the regression canvas besides the line?**

*Q: I tutor intro stats, and students can recite that big misses count more without really believing it. What does Claude's interactive scatter offer that would help?*

In the Claude Academy linear regression example, Claude builds an interactive scatter on Claude.ai with toggles for residuals and influence. Residuals concern how far off a point is from the line, while influence concerns how much the fit depends on a point. Students see the distinction by dragging points around. The other useful move is having them place the outlier themselves. Watching the line pull toward it is what makes the squared-distance weighting click, because they can see the larger miss being counted more heavily.